**Flagging a custom tool that may make destructive updates**

When a custom tool in the Claude Agent SDK might perform destructive updates, the annotation that says so is `destructiveHint`. Leaving it out normally means `true`, so it can look unnecessary to write. That default does not carry over to tools marked `always_ask`, the approval policy set through `permission_policy` in the TypeScript SDK from v0.3.301 on. For those calls a missing hint is treated as `false`, which is why the value has to be written out as `{ annotations: { destructiveHint: true } }` in the fifth argument of `tool()`.